Before a study opens, a hospital research pharmacist wants to know which extra medicines participants will need alongside the investigational drug, and when. Anthropic's clinical-trial-protocol skill, in the anthropics/healthcare GitHub repository, covers this in the drug dosing details of protocol Section 6.1, written by its Step 3 subskill. If pre-medications are required, Claude lists all of them, each with drug name, dose, route and timing relative to the study intervention, plus a rationale such as preventing infusion reactions or nausea. Antihistamines, antipyretics, antiemetics and corticosteroids are the examples. Claude separately lists supportive care medications for managing expected toxicities, with criteria for their use. These include growth factors (G-CSF, erythropoietin) and prophylactic medications (antiviral, antifungal, PCP prophylaxis). The skill's output is a preliminary protocol and is not medical advice.